John Albert, a business development rep at Anthropic, described how his team uses Claude to run inbound and outbound at scale. The team researches account books with Claude and drafts customer replies with it. Claude also helps the team address the ad-hoc requests that used to queue behind data teams.